# How to Grow a Claude Code Setup, Step by Step

If you are new to Claude Code, write a CLAUDE.md first and add other extensions only as a specific trigger appears. Most teams add them in roughly this order: CLAUDE.md, output style, skills, MCP server, code intelligence plugin, subagent, hook, plugin. The steps below cover the first four.

1. **Record conventions in CLAUDE.md.** Its contents load in every conversation, so it is the home for project rules of the "always do X" kind, such as "Use pnpm, not npm. Run tests before committing." Add an entry when Claude gets a convention or command wrong for the second time.

2. **Set an output style.** An output style is a set of instructions that fixes Claude's role, tone, and response format across a whole session. Reach for one when you keep asking for shorter answers, more explanation, or the same format, or when Claude should work as something other than a software engineer. Concise is a built-in style for shorter responses. A custom style could answer every question with a diagram first.

3. **Turn repetition into skills.** A skill is a markdown file of instructions, knowledge, or workflows. When you keep typing one prompt to start a task, save it as a user-invocable skill. When you paste the same playbook or multi-step procedure into chat for the third time, capture that as a skill too. A `/deploy` checklist and an API docs skill with endpoint patterns are typical results.

4. **Connect an MCP server.** MCP links Claude to external services and tools. If you keep copying data out of a browser tab that Claude can't see, connect that system. Claude can then query your database, post to Slack, or control a browser.